Every finding from a parallel subagent in Anthropic's orchestration mode example (Claude API, Python SDK, `claude-opus-5-6`) must state a one-sentence `claim`, the `evidence` that verified it (a file, line or command output) and a `severity` of `high`, `medium`, `low` or `info`. These objects go in a required `findings` array beside a required `summary` of two or three sentences. One call submits them all and ends the subtask. The tool is `report_findings`.

```json
{
  "summary": "The script computes Fibonacci numbers recursively. It runs without errors.",
  "findings": [
    {
      "claim": "fib(10) prints 55.",
      "evidence": "Command output from running sample.py",
      "severity": "info"
    }
  ]
}
```